**Drill: an agent's command fills the disk on self-hosted Claude Managed Agents (Docker Compose)**

*Scenario.* An agent ran a command that kept writing output until Docker's disk was full. Rehearse the responses below so they come quickly on a real host.

**Find and stop the writer.** Session volumes appear in `docker system df -v` under the name `<project>-ws-<session-id>`, which gives you the session ID. The matching container is found by label:

```bash
docker ps --filter label=cma-server.session=<session-id>
```

Stop it with `docker stop`, which removes the container too. Stop the container of the unneeded session whose volume you plan to delete as well.

**Decide about the files.** `docker volume rm <volume-name>` deletes them permanently. Anything worth keeping must be saved first, and a copy made through a container fails while the disk is full. On Linux, archive the volume's mount point to a different disk:

```bash
(umask 077 && sudo tar \
  -C "$(docker volume inspect -f '{{.Mountpoint}}' <volume-name>)" \
  -cf - . > <file-on-another-disk>)
```

**Clean the terminal, then restart.** Any API settings left in the shell would be handed by Compose to the server and used for its model calls. From the Compose directory, with `COMPOSE_FILE` and `COMPOSE_PROJECT_NAME` exported if the stack needs them:

```bash
unset ANTHROPIC_BASE_URL ANTHROPIC_API_KEY ANTHROPIC_AUTH_TOKEN
docker compose restart postgres
docker compose up -d
```

**Beat the repeat.** The agent's command can run again once the stack is back. Interrupt that session immediately, and then free more disk space.